**Which name to use for task retention before moving to Claude Enterprise**

Admins who raise session retention to `3650` so that idle work survives the move of Claude Desktop from a cloud provider to Claude Enterprise may find the task key under either of two names. Match what the configuration already contains, and if both names appear, update both values. A Claude apps gateway adds two rules: the retention keys belong in the catch-all policy and in each other policy that sets any of them, and the gateway takes the older name. The current name is `taskSessionRetentionDays`, and the older one is `coworkSessionRetentionDays`.